Not every way of shrinking context costs Claude Fable 5.2 its earlier reasoning. The Claude API's preserved-thinking check requires the history you send to match the history that produced each `thinking` block. A harness that truncates on a rolling basis, compacts while keeping the tail, or swaps in a summary written in the background alters that history again and again, which makes these Tier 3 recurring breaks. Shrinking done by the API itself does not alter what was sent, so server-side threshold compaction and context editing sit in Tier 0 and need no change.